Someone who has joined a Claude Team or Enterprise organization may want to give up their personal Claude account while carrying eligible work into the organization's workspace. The path is to select "Use your organization only," which offers two migration choices, and pick "Bring what you can." Anything worth keeping should be saved beforehand, since there is no way back after "Move now" is clicked: the personal account shuts, and Anthropic deletes it and any content left behind according to its data retention practices.